"Anthropic managed" and "Google managed" are the two variants of Claude Models on Google Cloud, and they treat per-message effort identically. Each offers this Messages API beta, which sets a new effort level for later turns of a conversation, on the ten models that the Claude API supports: Claude Fable 5.2, Claude Mythos 5.2, Claude Fable 5.1, Claude Mythos 5.1, Claude Opus 5.6, Claude Opus 5.5, Claude Opus 5, Claude Sonnet 5.6, Claude Sonnet 5.5 and Claude Haiku 5.5.